Counsel for a developer tools startup has found the company's code copied into someone else's GitHub repository. He wonders how much detail about the location the complaint needs, and whether pointing at the account's front page is enough.

The standard comes from DMCA §512(c)(3), which requires "information reasonably sufficient to permit the service provider to locate the material." The takedown skill in the ip-legal plugin of Anthropic's claude-for-legal repository says URLs alone are usually enough to meet it, but that the sender must be precise. Step 2 of `/ip-legal:takedown --send` accordingly asks for specific permalinks to the infringing material. He should supply links that lead to the copied code itself. The skill also notes that §512(c)(3) is an element-by-element statute, so a notice missing a required element is defective.